**Token rates for `claude-fable-5-2` beside `claude-fable-5`**

`claude-fable-5-2` bills less per token than its predecessor `claude-fable-5` in each of the three categories below. All figures are USD per million tokens.

| Token type | Claude Fable 5.2 | Claude Fable 5 |
|---|---|---|
| Input | $8 | $10 |
| Output | $40 | $50 |
| Prompt cache read | $0.20 | $1 |

Prompt cache reads show the steepest drop, to one fifth of the earlier rate. The cache read price is set per model, so neither figure in that row should be assumed for other Claude models.